The `BetaSelfHostedWork` object that the Claude API's beta Update Work Item endpoint returns has `type` "work". In the example 200 response, it carries identifiers, a `data` object of type "session", the metadata, a secret, a state and several lifecycle fields (most values below are placeholders):

```json
{
  "id": "id",
  "acknowledged_at": "acknowledged_at",
  "created_at": "created_at",
  "data": {
    "id": "id",
    "type": "session"
  },
  "environment_id": "environment_id",
  "latest_heartbeat_at": "latest_heartbeat_at",
  "metadata": {
    "foo": "string"
  },
  "secret": "secret",
  "started_at": "started_at",
  "state": "queued",
  "stop_requested_at": "stop_requested_at",
  "stopped_at": "stopped_at",
  "type": "work"
}
```